**Releasing a held wait call for the user**

A wait call that your application is holding (leaving unanswered) on the Claude API should be released when the user writes. Send one message containing the wait answer, any late results from async calls, and the user's text last. If a call stays running, Anthropic recommends appending a space and this to the answer's `content`:

```text
If a message from the user follows that you have not answered and it needs a tool call, make that call now. Otherwise write your reply in a response with no call, even if you can only say that the work is still running. Do not call wait in that response.
```